**Q: When can a Claude for Manufacturing skill tell me that the dashboard was updated?**

A: Only when the publish call returned a URL in that same run, a rule the plugin's scheduling document takes from `live-dashboard.md`. After a successful publish, a skill may say "Updated the Operations Command Center", because that is a statement about a call that ran.

The permission never extends to statements about a schedule. A skill may not say "the dashboard will update every morning", because nothing in the plugin makes that happen. Claude for Manufacturing ships no scheduler, and the recurring trigger belongs to the host.